Printing each streamed event directly gave a bedtime-story app's Java developer a console full of object dumps instead of a story about a sleepy fox. The words are nested a few levels inside the events.

With the Anthropic Java SDK, `createStreaming` delivers `RawMessageStreamEvent` objects, and the text is three steps down. First, `event.contentBlockDelta()` picks out the delta event, which carries a new piece of content. Next, `delta().text()` on that delta event gives the text delta. Last, `textDelta.text()` returns the string itself:

```java
streamResponse.stream()
    .flatMap(event -> event.contentBlockDelta().stream())
    .flatMap(deltaEvent -> deltaEvent.delta().text().stream())
    .forEach(textDelta -> System.out.print(textDelta.text()));
```

These fragments suit live display. To get the complete story as a message, the developer passes the events to `MessageAccumulator` rather than joining fragments by hand.